Noor is migrating a large legacy codebase with Claude Code's `opusplan` alias, which plans with `opus` and executes with `sonnet`. In her setup those two aliases point to versions that don't have the larger window by default, and her long sessions keep running out of room.

Adding the `[1m]` suffix requests the 1M (1 million token) context window where `opus` and `sonnet` don't have it by default:

```
/model opusplan[1m]
```

The suffix doesn't extend Opus planning. Plan mode still uses Sonnet once the conversation passes 200K tokens, and running `/compact` is how Noor gets back to planning with `opus`.

The suffix is for setups like hers. Opus 4.7 or later and Sonnet 5 or later already have a native 1M window.